A test user of a Linked billing app (Claude Platform OAuth, beta) is someone on the app's **Test users** list. That person links an organization in which they hold either the Admin role or the Billing role. Until the app is live, the linked organization can be the same organization that owns the app.